Configuring a skill, command file, subagent, output style, or rule in Claude Code happens inside the file itself, in a YAML block at the top called frontmatter. The accepted fields differ from one file type to another, so check the set for the type you are editing. For a rule file in `rules/`, the single accepted field is `paths`, which makes the rule load on demand for matching files.